**Q: I keep helper executables in a `bin/` folder at the root of my Claude plugin. I figure claude.ai will just skip what it doesn't support, right?**

That assumption fails for this folder. A top-level `bin/` directory in a plugin folder stops claude.ai and Cowork from installing the plugin at all. The whole plugin is blocked, including its skills, commands, and connectors.

Other unsupported components are handled more gently. Chat ignores a local MCP server, for example. It also ignores agents and hooks without an error, except in a conversation with the unified Claude experience, which combines chat and Cowork.

If you want people on claude.ai or Cowork to install your plugin, leave out the top-level `bin/` directory. A skill can include code in a `scripts/` folder next to its `SKILL.md`.